**Choosing whether Claude acts or advises**

How should an assistant treat an ambiguous request? With current Claude models, Claude 4.6 and later and Claude Haiku 4.5 among them, a prompt can set the default. For action, a system prompt block named `<default_to_action>` includes:

```text
If the user's intent is
unclear, infer the most useful likely action and proceed, using tools to discover any
missing details instead of guessing.
```

For caution, a block named `<do_not_act_before_instructions>` includes this, and allows edits only on explicit request:

```text
When the user's intent is ambiguous, default to providing information, doing
research, and providing recommendations rather than taking action.
```